Usage of a greeting-card message generator tripled one weekend, and its maintainer had no record of what was being asked. He wants a history of requests and replies but isn't sure who else would be able to read it.

For Claude Models on Google Cloud (Google managed), Agent Platform's request-response logging service logs prompts and completions. Turning it on gives neither Google nor Anthropic any access to your content. That sets it apart from data sharing, a separate setting for Claude Opus 5.6 that does let Anthropic access prompts to the model and its responses.

Anthropic recommends keeping at least the last 30 days of logs, which help you understand your activity and investigate possible misuse such as an unexplained spike. If data sharing is already on, set `updateMask` to `loggingConfig` in the `setPublisherModelConfig` request that changes logging, so that sharing stays on.